FIFO, LIFO and AVG are three of the six cost basis strategies in TRES Finance. FIFO (first-in, first-out) disposes of the earliest acquired lots first, and the tres-cost-basis skill in the TRES Finance plugin for Claude Code describes it as "the most common method". LIFO (last-in, first-out) disposes of the most recently acquired lots first. AVG applies the weighted average cost across all lots.